**Changing files, pages, and lists in SharePoint and OneDrive**

Editing items in a SharePoint list from Claude Desktop's local Microsoft 365 connector, whether adding, updating, or deleting them, needs `Sites.ReadWrite.All`. Publishing an HTML page on a SharePoint site and revising it afterward needs a pair of scopes instead, `Sites.Read.All` and `Files.ReadWrite.All`. Making a file's sharing link, and creating, updating, renaming, moving, copying, or deleting files and folders the user can edit in OneDrive and SharePoint, also come from `Files.ReadWrite.All`.